A cabinetmaker is quoting a kitchen that includes a type of work he has never billed before. It is absent from his past jobs and from his rate card, his list of standard prices.

For a line like this, the output template of the proposal-builder skill in Anthropic's Small Business plugin tells Claude to show the proposal as complete except for the gap and to make the ask trivial. The line stays blank, and the total is written as the priced amount plus the open item. The template's made-up example:

```
**USD 12,400 + controls integration** · Everything priced except one line.

Line 4 — Controls integration: $______

No comparable in your history and nothing in the rate card. Give me a number
and this is ready to go. Everything else is built.
```

The cabinetmaker supplies that one number to finish the proposal.